**Q: First time here! What's the smallest Python script that gets a reply from Claude through Amazon Bedrock's Messages API?**

Install the SDK with `pip install -U "anthropic[bedrock]"`, then import `AnthropicBedrockMantle`, the client for the `bedrock-mantle` endpoint. Give it a region through `aws_region` and call `client.messages.create` with a model ID, `max_tokens`, and your messages:

```python
from anthropic import AnthropicBedrockMantle

client = AnthropicBedrockMantle(aws_region="us-east-1")

message = client.messages.create(
    model="anthropic.claude-opus-5-5",
    max_tokens=1024,
    messages=[{"role": "user", "content": "Hello, Claude"}],
)

print(next(block.text for block in message.content if block.type == "text"))
```

The last line finds the first content block whose `type` is `"text"` and prints it. No credentials are passed here, so the client uses `AWS_BEARER_TOKEN_BEDROCK` if set, and otherwise its AWS credential chain.